**How to assemble a TRES Finance ledger link**

These steps follow the tres-ledger-link skill in the TRES Finance plugin for Claude Code, which builds filtered links to the Transactions tab of the TRES Finance ledger.

1. **Find the organization's subdomain without asking.** Run the MCP `get_viewer` query, `query { viewer { orgName } }`, and use the returned `orgName`. Plan to state this subdomain in the final message so that the user can fix a mistake in one shot.

2. **Read the requested filters and settle ambiguity.** A request for "USDC" is unclear when the organization holds several USDC variants, and "Q1" is unclear without a year. Ask before generating anything in such cases, because a wrong value produces a broken or empty view silently. Take only the filters that the user explicitly named; the dashboard supplies defaults for the rest, and extra parameters add noise.

3. **Look up unknown IDs.** Many multi-select filters take IDs. When the exact ID is not known, query the BFF through the `execute` MCP tool first. The skill rules out guessing.

4. **Write the base path.** It is `https://<org-subdomain>.tres.finance/ledger`, and no further path segment comes after `/ledger`. Add `?` and then the query string.

5. **Encode the values.** URL-encode each value, so that a space turns into `%20`. A comma inside one value is encoded, while a literal comma separates distinct items of a multi-select array. This fragment shows two platforms and an encoded space:

```
?platforms=ethereum,bitcoin&dateType=Last%20month
```